**Our Claude-powered search assistant has a product rule: reply within ten seconds or users leave. How should a rule like that shape my eval?**

Treat it as a hard product ceiling and let it guide which side-channel metrics you choose. Side-channel metrics are per-case measurements that the eval runner logs besides output quality: output length, tool-call count, refusals, hitting `max_tokens`, format adherence for structured output, cost and latency.

Select from that menu according to what matters for the specific flow being evaluated, and hard ceilings are part of that question. A requirement that the app "must answer in under 10 s" makes latency an obvious pick. A different flow in the same product might care about cost or output length instead, so make the selection per flow.